When a subagent is converted into a tool, only one part of the change reaches every eval task: the edit to the main agent's prompt and targets. For that reason Anthropic's single-agent-loop-kit, in step 4 of its skill, wants every line touched there recorded in the variant's `change.md`. The edit itself drops the subagent from the handoff targets and from any rule mentioning it, so the scored variant can reach it solely through the tool. No more than a sentence about when to call the tool goes in; the tool description carries most of that guidance.